A build engineer faces a puzzle. The test environment for an automated security scan needs the internet to download packages, yet she doesn't want the scanning agent roaming online or leaving one run's mess for the next.

Anthropic's guide "Using LLMs to secure source code," published May 27, 2026, separates setup from scanning. The sandbox, the isolated environment where the agent and target run, gets network access only during setup:

1. Pull the dependencies, build, install tools and deploy the target.
2. Run the existing tests to confirm everything works.
3. Snapshot the environment and remove its network access.

While scanning, traffic is allowed only to the model API, routed through a local proxy. The snapshot is loaded at the start of each run, so every scan begins from the same clean slate.